**Q: Key mounted, settings edited, agent identity issuer published. A plain restart of self-hosted Claude Managed Agents should pick it all up, right?**

Not on Docker Compose during the initial issuer setup. There, go to the directory that holds the Compose file and run this instead of a restart:

```bash
docker compose up -d
```

Two situations call for something else. If the server runs on Kubernetes, follow the procedure called "Apply a change to the settings file." Use that same procedure when you changed only the settings or the key files. The `docker compose up -d` command is for the first-time setup of agent identity, the feature in which your server signs short-lived tokens that name each agent, where you also edited `docker-compose.yml`.